**`onCollaborateChange` and `onRenderedAppOpened` (Zoom Apps SDK)**

`onCollaborateChange` is the Collaborate event in the Zoom Apps SDK and fires when Collaborate mode state changes. `onRenderedAppOpened` is listed under Layers events and fires when an immersive or camera rendering context has opened. Each must be named in the `capabilities` array, with listeners added after a successful `zoomSdk.config()` call.

```javascript
zoomSdk.addEventListener('onCollaborateChange', (event) => {
  console.log('Collaborate state:', event);
});

zoomSdk.addEventListener('onRenderedAppOpened', (event) => {
  console.log('Rendering context ready');
});
```